**Our product got rebranded. Do I have to create new Claude Platform workspaces to get the new name on them? Most of our traffic still runs in the default one.**

Workspaces you created can be edited in place. In the Claude Console, select the workspace from the list, open the **More actions** menu (three dots), and choose **Edit details**. You can update the name or the color there and then save your changes.

The default workspace, which every organization has, is the exception. It can't be renamed, archived or deleted, so the new brand name can't go on it. If you want that traffic under a rebranded label, it needs a workspace other than the default, and only organization admins can create workspaces.